After upgrading a piano-tuning scheduler's desktop agent, its developer notices that even the shortest request now reports thousands more input tokens than before. The prompt has not changed. Only the computer use tool entry has, from `computer_20251124` to this:

```json
{ "type": "computer_toolset_20260801" }
```

The fixed overhead of computer use, which lets Claude control a desktop, differs by tool version. With default members (the individual tools such as `screenshot` and `left_click`), the toolset adds about 4,500 input tokens, a figure that includes both the member definitions and the tool use system prompt. The earlier beta versions, `computer_20251124` and `computer_20250124`, are counted in two parts: 466–499 tokens added to the system prompt, and about 735 input tokens per tool definition, a number measured with `computer_20250124`. Those smaller figures do not apply to the toolset, so the developer updates the cost estimate.